# Troubleshooting: behavior shifted although the Claude model ID did not change

**Symptom.** An application has sent requests to the same Claude model ID, say `claude-opus-4-7`, with stable results. Small differences in behavior now appear, and the team has changed nothing on its side.

**What can be ruled out.** A silent model update is not the explanation. A model ID identifies a pinned version, so the underlying model holds constant throughout the ID's lifetime. Anthropic does not revise the weights or configuration behind an existing ID. A newer version would have been released under an ID of its own.

**Most likely cause.** The weights are fixed, but the serving infrastructure that surrounds them can change over time. That infrastructure includes components such as the request router, the safety classifiers and the sampling logic. An update to it occasionally produces minor differences in observable behavior with the ID and weights untouched. For unexpected differences on an ID that used to be stable, such an update is the most probable source.

**A check to run first.** Confirm that the string in the request is a model ID and not an alias. On the Claude API, the Claude 4.5 models accept shorter aliases such as `claude-haiku-4-5`, each of which points to the most recent dated snapshot for its minor version. The pinning guarantee leaves aliases out. When the configuration holds one, replace it with a dated ID such as `claude-haiku-4-5-20251001`, and the application is then covered by the guarantee.